The metrics-review skill in Anthropic's product-management plugin urges care about attribution, the explanation of why a metric changed. It warns that "Correlation is not causation" and says that if a metric moved, the review should acknowledge uncertainty about why. A related tip holds that not all metric movements matter: small fluctuations are noise, and attention belongs on meaningful changes.